# Decision Guide: Answering the Multi-Agent Swarm Setup Questions

The multi-agent-swarm plugin's launch command for Claude Code asks three setup questions when it is run without a task list file. This guide covers the options as the command appears in the command-development skill of Anthropic's plugin-dev plugin (repository anthropics/claude-plugins-official). Each question is asked with AskUserQuestion, the tool that presents labeled choices.

## How large is the project?

The header is "Agent count" and the question is "How many agents should we launch?"

- For a simple project, the command describes 2 agents as best.
- A medium project is matched with 3 agents.
- The standard team size is 4 agents.
- Large projects are matched with 6 agents.
- Complex multi-component projects are matched with 8 agents.

## Do the tasks already exist in a file?

Under the header "Task setup", there are three routes.

- Pick **File** if a task list file is ready. The command asks for its path and validates that the file exists and is correctly formatted.
- Pick **Guided** to create tasks interactively. This starts iterative task creation, which repeats for each agent up to the count chosen earlier.
- Pick **Custom** for some other approach.

## Who directs the work?

The "Coordination" question is "How should agents coordinate?"

- **Team Leader** fits when one agent should coordinate the others.
- **Collaborative** has the agents coordinate as peers.
- **Autonomous** means independent work with minimal coordination.

As an illustration, a user with a medium project, no written tasks and a wish for one coordinating agent would answer 3 agents, Guided and Team Leader.